**The `cma-server-db` Secret and `pg_dump`**

`cma-server-db` is the Kubernetes Secret where a default install of self-hosted Claude Managed Agents keeps the database password. It matters during an upgrade on Kubernetes, because the upgrade machine needs `pg_dump`, and you should check that `pg_dump` can connect to the database. Choose a `pg_dump` with the same major version as the database server, which is 16 or later. With a mismatched major version, a restore can fail.